**The Claude Cookbook content moderation recipe**

The content moderation recipe is an entry in the Claude Cookbook that demonstrates an example implementation of content moderation built with Claude. Content moderation here means deciding which content should be flagged and which should be allowed. Anthropic's content moderation guide points readers to this recipe to see an implementation. Its address is https://platform.claude.com/cookbook/misc-building-moderation-filter.